Supplying a bearer token in Go code, in place of AWS credentials, happens through an AWS config struct from `github.com/aws/aws-sdk-go-v2/aws`. The Anthropic Go SDK accepts that struct for Amazon Bedrock's `bedrock-runtime` endpoint with `bedrock.WithConfig`, and the helper that wraps the token string is `bedrock.NewStaticBearerTokenProvider`.

```go
cfg := aws.Config{
	Region:                  "us-west-2",
	BearerAuthTokenProvider: bedrock.NewStaticBearerTokenProvider("your-bearer-token"),
}
client := anthropic.NewClient(bedrock.WithConfig(cfg))

message, err := client.Messages.New(context.TODO(), anthropic.MessageNewParams{
	Model:     "us.anthropic.claude-opus-4-6-v1",
	MaxTokens: 1024,
	Messages: []anthropic.MessageParam{
		anthropic.NewUserMessage(anthropic.NewTextBlock("Hello!")),
	},
})
if err != nil {
	panic(err)
}
fmt.Println(message.Content[0].Text)
```

This call targets Claude Opus 4.6. Pin your SDK version, because the newest one sends API version `2026-10-21`, and models numbered 4.6 or lower can respond with a 400 error on Bedrock.